**`ANTHROPIC_BASE_URL` and `HTTP_PROXY` in a `--network none` container**

`ANTHROPIC_BASE_URL` and `HTTP_PROXY` can be pointed at a port on `localhost` when Claude Code is configured to use a proxy. In a Docker container started with `--network none`, the proxy runs on the host and is reached through a Unix socket mounted into the container, for example with `-v /var/run/proxy.sock:/var/run/proxy.sock:ro`. If either variable names a `localhost` port, relay that port to the socket inside the container.